An online shop's support agent can issue refunds, and the owner wants a staff member to okay them first. Overnight nobody is at the desk, so the developer also needs a rule for those hours.

Claude Managed Agents supports this with a confirmation round-trip. A tool call that needs the client's decision arrives on the session's event stream with `evaluated_permission === 'ask'`, and the client replies with `user.tool_confirmation`. The TypeScript SDK loop covers all three tool-use event types:

```ts
for await (const event of stream) {
  if (
    (event.type === 'agent.tool_use' || event.type === 'agent.mcp_tool_use' || event.type === 'agent.custom_tool_use') &&
    event.evaluated_permission === 'ask'
  ) {
    await client.beta.sessions.events.send(session.id, {
      events: [{
        type: 'user.tool_confirmation',
        tool_use_id: event.id,
        result: (await approve(event)) ? 'allow' : 'deny',
      }],
    })
  }
}
```

The developer writes `approve()`. It can ask a person or apply the shop's own rule, and it should deny when unattended.